`/v1/organizations/usage_report/messages` is the usage endpoint of the legacy Usage and Cost API, and it can be called on Claude Models on Google Cloud (Anthropic managed). The telemetry destinations API is callable on that platform too. Its endpoints are for sending OpenTelemetry traces to your observability platform. Both use the platform's credentials and its organization-level base URL.